**Comparison: what Claude changed for League's engineers and for its non-coders**

Two leaders at League, a healthcare software company, described different groups in Anthropic's customer Q&A. Jordan Christensen, SVP of Data and AI Engineering, spoke about engineers. Signy Roland, AVP of AI Transformation, spoke about teams that are not coders or engineers.

| | Engineers (Christensen) | Non-coders (Roland) |
|---|---|---|
| Tool named | Swarm, League's own orchestration layer built on Claude Code | Claude Design, with League's design system and branding built in |
| Scale | Fifty agents can run at once on one problem | Finance has more than 60 automated processes |
| Work handed off | Each agent takes a piece of the build, writes the code, runs the tests and opens a pull request | Month-end, quarter-end and payroll work that used to be manual |
| Against other tools | He uses other agentic coding systems too but keeps coming back to Claude because of trust | Earlier tools could set up a plan or suggest a spreadsheet formula, but only Claude unlocked doing the work |

Christensen said nobody watches the Swarm agents work, and nobody needs to, because none of it ships until an engineer reviews it and signs off. He added that Claude does the thing he needs done and keeps handling harder problems, and that every release he has picked up let him hand off something he was doing by hand a month before.

Roland summarized the shift for non-coders as going from AI telling them how to do something to AI just doing it. She also said the roles are blurring: compliance, legal and finance are now coding, along with the COO. Content for the weekly town hall and the company conference comes out of Claude Design, so staff no longer spend hours polishing decks.